**Q: Our team always argues over who has to take notes. Does Claude Meetings handle that, or does it do more than note-taking?**

Notes are covered, and it goes further. With Claude Meetings, Claude writes the notes and action items so that no one on the call has to. It also works live with the team to build docs, whiteboards or other artifacts, and teammates on the invite can refine them as the meeting goes on. Anthropic's example is a team planning a customer event: someone says, "Claude, start a doc for this plan," Claude writes up what the team has said so far, and teammates on the invite edit the plan while the discussion continues. Later, someone asks Claude to put the timeline on a whiteboard.